**Q: Planning next sprint: we move to version 1 of the Anthropic Python SDK. Where should the engineer on that ticket start reading, and is there a command for it?**

Put two resources on the ticket. One is the v1 migration guide in the SDK's repository: `https://github.com/anthropics/anthropic-sdk-python/blob/main/MIGRATION.md`. The other is the `/claude-api upgrade python` command. Both cover existing code from the `httpx` era.

The background is that the `anthropic` package has been built on `httpx2` instead of `httpx` since 1.0. Any place where your code passes the SDK an object from the `httpx` package, such as `httpx.Timeout`, `httpx.Client`, a transport or limits, will be rejected or fail at request time after the upgrade. Code that imports the HTTP library itself should switch to `import httpx2 as httpx`.